A restore from an old backup wipes the secrets that a theater box-office assistant saved when each venue approved paying for its own Claude usage. The developer looks for a way to download them again.

There isn't one. In Linked billing (beta, Claude Platform OAuth), the code exchange that follows a customer's approval returns the customer's OAuth tokens only once. Requests billed as the app's operator service account don't use those tokens. They are required, however, for using a separate credential for each customer, which is the reason to store them as secrets even when unused.

The refresh token, issued when the app asked for `offline_access`, is the costly loss. The app can't get it again unless it unlinks the venue and the venue links again. Write the tokens to secret storage as soon as the exchange returns.